After coffee breaks, Arjun wonders whether Claude Code is still reusing the earlier part of his conversation or has to process it all again. He has been guessing from how the next reply feels.

The Claude Code status line gives a direct reading. This bottom bar shows the output of a script that receives session JSON on stdin, and the `prompt_cache` object in that JSON holds prompt cache statistics for the main conversation, including the hit ratio, misses and whether the cache is warm. It requires Claude Code v2.1.251 or later and is absent until the main conversation's first API response, so the script has to cope with a missing object at startup.

```python
import json, sys
pc = json.load(sys.stdin).get("prompt_cache")
if pc:
    state = "warm" if pc["warm"] else "cold"
    print(f'cache {state}, hit {pc["hit_ratio"]}, misses {pc["misses"]}')
```